String formats in a schema for Claude API structured outputs, the feature that holds Claude's output to a JSON schema, come from a list of ten supported values. They are `date-time`, `time`, `date`, `duration`, `email`, `hostname`, `uri`, `ipv4`, `ipv6` and `uuid`. A property that holds an email address can be declared this way:

```json
{"type": "string", "format": "email"}
```